**What personal account holders need to hear before a move into Claude Enterprise**

Members with a personal Claude account on the company's email domain need to know when the move begins, that they have 30 days, and that they can either bring conversations and projects or start fresh. They also need telling that custom skills and connected apps stay behind and anything important should be saved first, that silence leads to a fresh account, that the personal account is deactivated, and which admin or help channel takes questions. Admins deliver all of this in a notice sent before initiating the Claude Enterprise domain claim.